A developer is making a notes app for field researchers who spend weeks at remote sites without a network connection. Search by meaning has to run on their own machines, so a hosted service that converts notes into vectors will not work.

Anthropic offers no embedding model, but Voyage AI by MongoDB, the provider covered in Anthropic's embeddings guide, has one that he can run himself. `voyage-4-nano` is an open-weight text embedding model under the Apache 2.0 license. He downloads it from Hugging Face at `https://huggingface.co/voyageai/voyage-4-nano` and runs it on his own hardware. It is not available through the Atlas Embedding and Reranking API.

The model has a context length of 32,000 tokens. Its default embedding dimension, the count of numbers per vector, is 2048, whereas `voyage-4-large`, `voyage-4`, and `voyage-4-lite` default to 1024. It also supports 256, 512, and 1024, so his storage must match the size he picks.